**Worked example: a recurring report in Cowork under the HIPAA configuration**

Priya's Claude Enterprise organization has the HIPAA configuration applied, the setting that brings Cowork (local mode) under its Business Associate Agreement (BAA) with Anthropic. An Owner has turned on Cowork in Organization settings > Cowork. Priya wants Cowork in Claude Desktop to assemble a report every week.

**Scheduling.** She creates a scheduled task that runs on her own computer, which is available and covered under the BAA. The same is true of local scheduled tasks in the Code tab of Claude Desktop. A scheduled task that runs in the cloud is not available.

**Background work.** Her first idea was Dispatch, the Cowork agent that runs tasks in the background. Dispatch isn't available under the configuration. Neither is computer access, which would let cloud sessions and cloud scheduled tasks use a linked computer's files, apps, and browser.

**Research.** The report needs current information. Web search is covered, but in Cowork it stays off until an Owner turns on Web search in Organization settings > Capabilities; in Claude Code it is already available. Priya can't have Claude retrieve a particular URL, because web fetch is not available.

**Approvals.** To cut down on prompts, she asks an Owner for "Automatically approve" mode. It is covered and is enabled on the same Capabilities page. "Skip all approvals" mode is not available.

**Context.** Project memory in Cowork is available and covered, as is auto memory in Claude Code. The memory stays on Priya's computer until someone deletes it, and it isn't synced to her account.

**Sharing.** Session sharing links are not available, so she can't send a colleague a link to the session. Claude Code Remote Control, which continues a local session from a phone or browser, is also unavailable.